**Conversation history in Claude API tool use**

Conversation history is the list of user and assistant messages exchanged so far. Claude does not store it between Claude API calls, so the developer manages it manually. Tool use adds a requirement. When Claude decides to use a tool (a function that the developer makes available), the assistant message contains multiple blocks, typically a text block and a tool use block. The history must preserve the entire content structure of that message, with every block included.